# Worked example: client authentication for a back end on Kubernetes

A team runs the back end of "Example Analytics for Claude" on Kubernetes and has created an OAuth app for Linked billing, the beta Claude API feature that lets customers pay for their own Claude usage. The back end now has to show `auth.claude.com`, Anthropic's authorization server, that its requests belong to the app. It does so with a client assertion: a short-lived JWT issued by the team's identity provider.

An admin opens the app's **Client authentication** tab in the Claude Console and picks Kubernetes as the **Identity provider**, the issuer that signs the back end's tokens. AWS and Google Cloud are other examples of issuers, and **Register a new issuer** adds one to choose from.

Next comes matching. The admin can enter a **Subject pattern**, compared with each token's `sub` claim, or define claim conditions under **Advanced match options**. The team chooses a subject pattern that covers only this back end, because any matching token from the provider is accepted by `auth.claude.com`.

After a click on **Save**, the tab reveals the **Expected audience**. The team configures its provider to put precisely that value in the `aud` claim of each client assertion.

Last, the team decides on a lifetime. The issuer's maximum is 1 hour by default, and the team issues assertions that expire well before that. An intercepted assertion is usable by whoever holds it until expiry, so a shorter lifetime narrows that window.